Members go live last in a well-ordered Claude Enterprise deployment, and they do so by group. Immediately before that, visibility is turned on. Working backward from there, spend is set after governance, governance after access, and access after structure, which opens the plan. An administrator preparing for the stakeholder kickoff writes an owner and a start date beside each of these steps. This ordering is the recommended sequence for a Claude Enterprise rollout plan.